Whatever is known about a lead goes into the enrichment request. A known name becomes `first_name` and `last_name`, a known company becomes either `domain` or `organization_name`, a supplied LinkedIn URL becomes `linkedin_url`, and a supplied address becomes `email`. One setting is fixed rather than conditional: `reveal_personal_emails` is `true`. These are the instructions that the Apollo plugin's enrich-lead skill gives Claude for `mcp__claude_ai_Apollo_MCP__apollo_people_match`, a call preceded by a warning that it uses 1 Apollo credit.